**Q: numpy 2.0 trouble in my scvi-tools environment. Known problem? Fix?**

Yes, it is a known one. The environment setup reference for scvi-tools, part of the bio-research plugin in the GitHub repository anthropics/knowledge-work-plugins, includes numpy 2.0 issues in its table of known compatibility problems. It names early 2024 builds as the affected versions. The fix it gives is to install a numpy release below 2.0:

```bash
pip install numpy<2.0
```

This entry is scoped to those early 2024 builds, unlike the CUDA version mismatch in the same table, which the reference says can occur with any version.